**I'm wiring Safety Notices into our ticket queues. What do I route on, and who acts on each type?**

Route on `kind.type`. A Safety Notice is Anthropic's message about your Safety Cases or your organization, available from the Safety Cases API (beta, part of the Compliance API), and its kind decides how it's answered.

| `kind.type` | Meaning | How it's answered |
| --- | --- | --- |
| `response_requested` | A request to respond | Respond to the Safety Case |
| `question` | A question | Contact your Anthropic account team |

The third kind, `warning`, is a warning from Anthropic. So `response_requested` tickets belong with whoever responds to Safety Cases, and `question` tickets belong with whoever talks to your Anthropic account team. Add a fallback queue, because Anthropic can add other kinds.